**Reading a few outputs before believing an LLM grader**

Reading a handful of outputs by hand is how a `/claude-api hillclimb` run tests a score increase that seems too big for its cause. The reader looks for a surface pattern, newly added by the change to the Claude-powered app, that the LLM judge may be rewarding. So that the doubt stays with the variant, it is written in one line into that round's `summary.json` and appears as a warning badge in the full report viewer. The key is `suspicious`:

```json
{ "suspicious": "Judge may be rewarding the new closing phrase" }
```